**Review comments on a cost-control plan for Claude Models on Google Cloud (Anthropic managed)**

The plan under review covers two teams sharing one Google Cloud project that calls Claude Models on Google Cloud (Anthropic managed), the Claude API operated by Anthropic.

> "Team A uses the Default Workspace with a $500 limit."

This can't be configured. Spend limits are available for every workspace other than the Default Workspace.

> "Team B gets its own workspace with a limit, which caps what Team B can spend."

The limit bounds that workspace, but the team isn't confined to it. IAM roles granted on the project open all of its workspaces to the team. Move Team B into a dedicated Google Cloud project, then set a limit on the Anthropic organization belonging to that project.

> "Spend can never go past the limit."

Please reword this. Counting recent usage can take a few hours, and during that time requests may continue to succeed beyond a limit or the tier's cap. That extra usage is billed.

> "No organization limit is needed, because the page already shows a number."

Before anyone sets it, **Monthly spend limit** at `platform.claude.com/spending/spend-limits` simply displays the usage tier's cap, and it reads **No limit set** for a tier without one. To enforce a lower figure, set it explicitly and supply at least one recipient for spend limit emails.

> "At the tier cap, traffic continues."

On the Start, Build, and Scale tiers, hitting the monthly spend cap pauses API usage until next month. Restoring it earlier means requesting higher limits and mentioning the cap in the form's use-case field.